**Interceptors in the Anthropic Java SDK**

Interceptors became a supported feature of the Anthropic Java SDK client in version 2.36.0, which was released on 2026-06-04. It was the only feature in that release. A later version, 3.27.0 (2026-12-22), added `BetaAutoResumeInterceptor`, which resumes a turn that stops early.